The frontmatter `name` of a Claude Code plugin agent is used only when it is 256 characters or shorter. Claude Code ignores a longer `name` and names the agent after its file, which is the same fallback it applies when the field is missing. For example, `agents/security-reviewer.md` in `my-plugin` with an overlong `name` loads as `my-plugin:security-reviewer`, taking the last segment from the file name.